**Can the examples in a Claude classification prompt change from ticket to ticket, instead of being one fixed set?**

Yes, and that approach suits support queues with highly variable requests. Keep a dataset of examples in a vector database, a store that supports similarity search. For each incoming ticket, run a similarity search against the dataset and retrieve the most relevant examples for that query, then include them in the prompt you send to the Claude API.

This method has been shown to lift accuracy from 71 percent to 93 percent. Anthropic's classification recipe describes it in detail: https://platform.claude.com/cookbook/capabilities-classification-guide

It addresses a specific limit of static prompts, which is that varied tickets make it hard to fit enough examples into a single one.